A tech lead at a robotics startup, Jonas wants his team to stop bringing their own code-running add-ons into Claude Code. He commits the blocking option to the repository's project settings file, and nothing changes.

The add-ons are mods, plugins that run code inside Claude Code. The option, `allowManagedModsOnly`, belongs to the built-in guard, a policy mod that Claude Code loads ahead of every mod a user installs. Claude Code ignores the guard's options, `allowManagedModsOnly` and `allowModsToOverrideDenyRules`, in user, project or local settings files and in a file passed with `--settings`. Such an entry neither sets an option nor loosens one.

Jonas needs the entry placed in the organization's managed settings, under `pluginConfigs` and keyed by `cc-plugin-sec-default@builtin`. Once it is there, a developer who writes a different value into a personal settings file changes nothing, and the managed value still applies.